Input preprocessing is the work Claude does on a request before it writes any output text. It has three steps. Claude first tokenizes the prompt, breaking the text into smaller units called tokens. It then creates an embedding, a mathematical representation, for each token. Third, it adds context based on the surrounding text. Generation of the actual output begins only after all three steps are complete. Prompt caching is the feature that saves this work for reuse.